**`graph_cloud` values for Claude for Outlook**

`graph_cloud` identifies which Microsoft cloud a tenant is in when deploying Claude for Outlook:

| Tenant | `graph_cloud` |
| - | - |
| Commercial or GCC | `global` (default; may be omitted) |
| GCC High | `us-gov-high` |
| DoD | `us-gov-dod` |
| 21Vianet (China) | `china` |

Microsoft 365 tenants in GCC High, DoD, or 21Vianet must also register their own Entra application and pass its client ID as `graph_client_id`, since Anthropic's multi-tenant application exists only in the global cloud.